**Keeping the user's spelling in the search**

Someone types a library name with unusual capitalization or a version suffix, and the assistant runs several searches with reworded terms. To make sure the original string is among them, a developer using Claude Fable 5.1 at `low` effort can add Anthropic's search nudge to the system prompt. Under it, the model looks the name up before replying and is told to "include the name as the user wrote it in at least one query alongside any reformulations."